**Q: We started using Claude Managed Agents, and I'm mapping usage to our service accounts. One `svac_` ID won't match anything in our list. What am I missing?**

That ID most likely belongs to Anthropic's side of the setup. The usage report of the legacy Usage and Cost API (`/v1/organizations/usage_report/messages`, for Claude Console organizations) attributes usage from some Claude Managed Agents sessions to an Anthropic-managed service account with an ID of the form `svac_...`. That account isn't listed alongside the service accounts your organization creates, which is why the lookup finds nothing.

This applies to some Managed Agents sessions, not all of them. Have your mapping handle a service account ID that is absent from your own list.